Of 250 million vulnerabilities flagged by enterprise scanners, 83% were eliminated as benign after an investigation and triage run that took 20 hours, and the exploitable findings had auto-remediation triggered for them. These figures come from the claude.com case study on Kai, the cybersecurity company that did the work with Claude on its AI-native platform for autonomous defense.